Beatriz keeps a hand-edited list of the Slack channels where Claude has been invited, and it is always out of date. She also can't explain why a busy channel shows $0.00 in spend.

Claude Tag, Claude working in Slack channels, keeps that roster itself. The Channels tab under Claude's access lists every channel Claude Tag has been added to, automatically, whether it has spent anything or not.

Money is shown elsewhere. Spend by channel and per-channel limits live on the Usage page, which reports promotional-credit usage as $0.00; that may be what Beatriz is seeing. The Analytics page shows spend by channel read-only and includes promotional-credit usage in its List price column. She reads the full figure there and returns to the Usage page to change a limit.